A plugin version can include new sites, and an admin accepts them on the organization's behalf so that Claude is able to reach them. That admin decision is logged among the compliance activities that the Claude API lists for the authenticated tenant at `GET /v1/compliance/activities`. Its activity type is named `claude_plugin_listed_web_request_sites_accepted`.